An agricultural equipment dealer wants a yearly figure for how much its teams rely on Claude projects. The developer's draft reads one endpoint and plans to remove duplicates by ID.

Complete coverage in the Claude Enterprise Analytics API takes two calls. `/v1/organizations/analytics/apps/chat/projects` reports classic projects, which bundle chats, and `/v1/organizations/analytics/projects` reports the new projects experience, where a project is one ongoing conversation. Classic figures exclude usage in the new experience, so they can fall as people adopt it.

Removing duplicates by ID accomplishes nothing, because no project ID appears on both endpoints. An upgraded project can still show up twice: upgrading archives the classic project, leaves its chats there, and creates a new project with its own `chan_` ID. No field links the two IDs, so a count of combined rows can include the same team effort twice, and the yearly figure should say so.